**The MCP feature that Team and Enterprise plans lack in Claude Code**

MCP servers work in Claude Code on every provider, but one related feature is restricted by plan for people who sign in with a claude.ai account. It is listed as unavailable on both Team and Enterprise, and as available on Pro, Max, and Ultra. That feature is MCP events, so a subscriber who needs it has to be on one of those three plans.